**Q: If I connect to a subagent's stream late, or my connection drops and I reconnect, Claude Managed Agents will catch me up on the live text I missed, won't it?**

No, event deltas (the live text previews) have no replay. A connection opened after a model request started receives no deltas for that in-flight request, and a reconnect never replays the ones you missed. Timing is the remedy: read the session-level stream, and attach a watcher to the child thread's stream as soon as `session.thread_created` arrives. That catches the child's work from its first response onward. For complete content, rely on the buffered `agent.message` event. This applies under the `managed-agents-2026-04-01` beta header.